# Which event types to request from a Managed Agents session

The Claude API's beta List Events endpoint (`GET /v1/sessions/{session_id}/events`) has an optional `types[]` filter. Its values are identical to the `type` field on the events that come back, and leaving the filter off returns everything. The prefix of a type name is the quickest guide to choosing.

**For the user side of the session, use `user.` types:** `user.message`, `user.interrupt`, `user.tool_confirmation`, `user.custom_tool_result`, `user.tool_result`, `user.define_outcome`. System messages have a separate type, `system.message`.

**For the agent's activity, use `agent.` types:**
- Output: `agent.message`, `agent.thinking`
- Tools: `agent.tool_use`, `agent.tool_result`, `agent.mcp_tool_use`, `agent.mcp_tool_result`, `agent.custom_tool_use`
- Threads: `agent.thread_message_received`, `agent.thread_message_sent`, `agent.thread_context_compacted`

**For session state, use `session.` types:**
- General: `session.error`, `session.updated`, `session.usage`
- Session status: `session.status_running`, `session.status_idle`, `session.status_rescheduled`, `session.status_terminated`
- Threads: `session.thread_created`, `session.thread_status_running`, `session.thread_status_idle`, `session.thread_status_rescheduled`, `session.thread_status_terminated`

**For model requests and outcome evaluations, use `span.` types:** `span.model_request_start`, `span.model_request_end`, `span.outcome_evaluation_start`, `span.outcome_evaluation_ongoing`, `span.outcome_evaluation_end`.

**For workflow runs, use `workflow_run.` types:** `workflow_run.created`, `workflow_run.status_running`, `workflow_run.status_idle`, `workflow_run.status_ended`, `workflow_run.error`, `workflow_run.phase_started`, `workflow_run.phase_ended`.

Several names are easy to get wrong. The `session.` family has `session.status_terminated`, while the `workflow_run.` family has `workflow_run.status_ended`. A custom tool call is `agent.custom_tool_use`, but its result sits in the user family as `user.custom_tool_result`, because the client sends it. Thread events are also split across two prefixes: messages and context compaction appear under `agent.`, while creation and status appear under `session.`.

To rebuild only the exchange of messages, for instance, request two types:

```
GET /v1/sessions/{session_id}/events?types[]=user.message&types[]=agent.message
```